Keeping instructions separate from the customer's conversation feels tidy, which is why a developer building a Claude support chatbot might place every piece of information in the system prompt. The guidance for Claude support agents points the other way. Only role prompting, the description of who Claude is meant to be, stays in the system prompt. Most of the remaining prompt content gives the best results when it is written in the first `User` turn.